A logistics company lets its dispatchers query an internal shipment tracker from Claude. The platform engineer assumed that any change to the trusted certificates would land in the admin inbox, so she built a mail filter and waited. That filter will never fire.

Her setup is a Claude Enterprise MCP tunnel, which carries Claude's requests to a proxy inside the company network. Anthropic checks that proxy's server certificate against the tunnel's certificate authority (CA) certificates. When a CA changes, Anthropic sends no email, so spotting a CA that the organization didn't add is the organization's own job.

This matters because an attacker who holds both a connect token and a setup token can add their own CA and run a proxy that Anthropic trusts. She should watch the tunnel's page in Organization settings > Tunnels, and the Compliance API if that is turned on.